# Claude Cowork on Team and Enterprise Plans: Who Controls It and Where It Runs

On a Team or Enterprise plan, the organization's owners govern Claude Cowork. They decide three things: which people can use Cowork, where its tasks run, and which actions need approval.

## Two admin setups

Which set of controls an owner uses depends on what members see. The legacy Cowork settings, described here, apply when members still see **Chat** and **Cowork** as separate options. An organization that has turned on **Chat and Cowork unified** follows a different setup for the unified Claude experience, and Team and Enterprise organizations each have their own setup article for it.

## The starting state

Under the legacy arrangement, Cowork is on by default. The exception is an organization that has enabled HIPAA, where Cowork is off by default.

## Two places a session can run

A Cowork session on these plans runs either locally or in the cloud.

A *local session* does Claude's work on the user's own computer. Code runs inside an isolated virtual machine.

A *session in the cloud* runs tasks on Anthropic's infrastructure instead of the member's machine. Two practical results follow. Work continues across desktop, web, and mobile, so it isn't confined to one device. Scheduled tasks also run after the laptop closes, even when none of the member's devices is online.

A member who wants a scheduled task to run overnight with every device shut down is therefore describing a cloud session. A member whose work should execute on their own computer is describing a local one.